**When Claude should follow the team's way of doing a task**

At a translation agency, Hana keeps a long text file that describes how her team prepares a client quote: the order of the steps, the wording, a small script that counts words. She pastes the whole file into Claude at the start of each chat, and on busy days she forgets.

Skills are built for this. A skill teaches Claude how to do something your way through reusable instructions, scripts, and resources, and Claude loads them when they are relevant. Hana can turn her quote procedure and its word-count script into a skill and stop re-pasting the file. Skills fit the request "do this task the way my team does it." Connectors answer a different request, which is giving Claude access to tools and data.